`effort` support on Claude models is a per-model detail to be looked up, never presumed. Three questions belong to the lookup: whether a given model accepts `effort`, which levels it supports, and what happens when `thinking` or `effort` is left out of a request. The answers come from the live Models API or from current Claude Platform documentation. Releases change these details, so an answer remembered from an earlier model or written into an old note may no longer hold.